An Enterprise organization that wants to start documents, presentations, or visuals from a Claude template before October 15, 2026 needs an owner to enable them, because that is the date they become on by default for Enterprise. People on Free, Pro, Max, Ultra, and Team plans have them switched on by default already. The artifact templates that follow this rule, and that are offered on all Claude plans, are Docs, Slides, and Design.